One player of a tabletop adventure narrator app generates hundreds of scenes a night, and the developer would like Anthropic's token to tell her which player it is so she can slow that person down.

The token can't tell her. The app authenticates with App Attest through Claude for Foundation Models, a beta Swift package for Apple's OS 27 betas. App Attest proves one thing to Anthropic: this installation is a genuine, unmodified build of the app she registered. It says nothing about the person holding the device.

The access tokens issued afterward are scoped to her workspace and expire after 1 hour. They can only send messages and count tokens, and they carry no end-user identity. Anything that depends on who is playing, such as a nightly scene limit tied to a player's account, has to be handled in her app.